When a web app's back end relays browser traffic to the Claude API, it should build a fresh request instead of passing along the one it received. Otherwise the API handles the call as a browser request, even though a server sent it. The reason is the browser's `Origin` header, which a request forwarded as it is still carries.